A value received in `last_id`, `first_id`, or `next_page` from Anthropic's Compliance API should go into the following request untouched. Extracting meaning from it is unsafe, as the format inside can change and a parser built on it will fail with no warning. These values are the API's pagination cursors and page tokens, and they are opaque strings. When paging by cursor, a single request is limited to one of the two parameters, either `after_id` or `before_id`.